Ask three questions before setting up the replacement install in a certificate option change on a Claude Enterprise MCP tunnel. Does the replacement need a certificate authority (CA) that the tunnel doesn't have yet? Is the tunnel's second CA in use by another install? Is the first install's CA shared with no other install, leaving added hosts aside? A single no means the first install stays for now. Three yes answers mean you remove the first install early, ahead of setting up the second.